Viator is an app listed in the Claude marketplace on claude.com. Its listing carries the tagline "Book travel experiences around the world". The app lets users discover and book things to do by searching Viator's catalog, which covers tours, attractions and experiences. Searches are written in natural language, meaning ordinary sentences of the kind a person would say when asking about a trip.